The CTO of a small SaaS company wants Claude Code kept away from `.env` files and the secrets folder, and wants developers unable to switch on `bypassPermissions` mode. As Owner of a Claude for Enterprise organization (Claude for Teams qualifies too), she can save this in server-managed settings, the central configuration at **Organization settings > Claude Code > Managed settings**:

```json
{
  "permissions": {
    "deny": [
      "Bash(curl *)",
      "Read(./.env)",
      "Read(./.env.*)",
      "Read(./secrets/**)"
    ],
    "disableBypassPermissionsMode": "disable"
  },
  "allowManagedPermissionRulesOnly": true
}
```

The `deny` array enforces a permission deny list. Setting `disableBypassPermissionsMode` to `"disable"` turns off `bypassPermissions` mode, and `allowManagedPermissionRulesOnly` limits which permission rules from developers' settings apply.

These deny rules have limits she should plan for. `Bash(curl *)` misses `sh -c 'curl …'`, and with the `Read` rules alone, programs such as scripts and MCP servers can still open the denied files.